**Recipe: a manual thinking budget that spans a whole tool loop (`ant` CLI)**

*Goal:* let Claude Sonnet 4.6 reason about every tool result before its next step, using legacy manual extended thinking on the Claude API. Thinking between tool calls, and not only before the first one, is called interleaved thinking.

*Command:*

```bash
ant beta:messages create --beta interleaved-thinking-2025-05-14 <<'YAML'
model: claude-sonnet-4-6
max_tokens: 16000
thinking:
  type: enabled
  budget_tokens: 10000
tools:
  - name: room_lookup
    description: Look up the capacity of a meeting room.
    input_schema:
      type: object
      properties:
        room:
          type: string
          description: The room name.
      required:
        - room
messages:
  - role: user
    content: "Can rooms North and South seat 40 people combined?"
YAML
```

*Ingredients:* the subcommand is `beta:messages create`, and `--beta` supplies the header that manual mode requires for interleaving. The YAML body carries the model, the token settings, the messages and the tools, each tool with a `name`, a `description` and an `input_schema`.

*Adjusting the budget:* 10000 sits below `max_tokens` here, but with interleaving active it may go above 16000. The budget is spread over every thinking block in one assistant turn, and a turn means the complete tool-use loop. Remove the header and the ordinary rule returns: `budget_tokens` must be less than `max_tokens`.

*Substitutions:* the header also works on Claude Opus 4.5 (deprecated on Anthropic-operated platforms), Claude Sonnet 4.5 (retired except on Amazon Bedrock `bedrock-runtime`) and Claude Haiku 4.5.

*Warning:* on Claude Sonnet 4.6, the header is deprecated. Claude 4.7 and later models reject manual extended thinking with a 400 error.